The budget spreadsheet for a website audit agent has one row for reasoning, multiplied by one per job. Each job fetches dozens of pages through tools on Claude Opus 5.6, and the developer also treats `max_tokens` as a cap on the whole job.

Both assumptions overlook interleaved thinking, in which Claude can think again after each tool result. It is part of adaptive thinking, on by default in the Messages API, and has to be counted when setting output limits or estimating cost for a task with many tool calls.

- **Cost:** each round of thinking is billed as output, and then as input for the rest of the turn.
- **Output limit:** `max_tokens` applies to each request, so it doesn't bound the loop. A task budget gives Claude a target for the turn.

The estimate should allow for several rounds of thinking per job.